**My Zoom app needs to delete meetings. I figure I have to request `meeting:master` for that, since write probably only covers creating and editing. True?**

Not according to the meetings table in the Zoom plugin's OAuth scopes reference. The plugin is a partner-built Claude plugin in the anthropics/knowledge-work-plugins repository, and it describes `meeting:write` as the scope to "Create, update, delete meetings", so deletion is already listed there.

The reference names three meeting scopes, each a permission requested during OAuth authorization. `meeting:read` is for viewing meeting details, `meeting:write` covers the three actions above, and `meeting:master` gives full meeting access. These apply to the current user. Their admin versions, which cover all users in the account, are `meeting:read:admin`, `meeting:write:admin` and `meeting:master:admin`.